**When an `Mcp-Param-{name}` header is left out**

A tool call over Model Context Protocol (MCP) Streamable HTTP, revision 2026-07-28, may supply no value for a parameter that is normally mirrored into a header. In that case the client sends no `Mcp-Param-{name}` header for it. The lookup is exact: the client follows the chain of `properties` keys from the schema root to the marked property and reads the arguments at that same path. The mark is the `x-mcp-header` annotation. If it sits on `region` nested under an object property `target`, the value comes from this position only:

```json
{ "target": { "region": "us-west1" } }
```